Work that repeats on each task or turn, such as reacting to a tool call in a live session, is driven by the application, so it belongs in application code through an Anthropic SDK and not in the `ant` CLI. The resources involved are sessions and events, handled with calls like `sessions.create()`, `events.stream()` and `events.send()`. This dynamic half of the Claude API is known as the data plane.